**Hidden characters in a prompt**

A technical writer copies a paragraph from a web page into Claude Code and asks for help turning it into a README. A coworker mentions that copied text sometimes carries characters nobody can see. She wants to know whether such characters would be sent along with her request.

Claude Code 2.1.277 improved prompt handling for this case. Invisible Unicode formatting and tag characters in a prompt are removed. The cleaned prompt is then shown for review before it is sent.

For her, the sequence has two steps. First, Claude Code strips those characters from what she entered. Second, it displays the cleaned version, which gives her a chance to read it over before it goes out. The removal covers Unicode formatting characters and tag characters that are invisible.